When a Terraform configuration needs only certain Anthropic Workspaces, up to 100 Workspace IDs can be passed as strings to the `ids` argument of `anthropic_beta_workspaces`, a data source of the Anthropic Terraform provider. Naming an ID does not guarantee that its Workspace comes back. A Workspace that the caller can't list is omitted, and the `include_archived` and `include_default` settings keep applying to the result. Passing `ids = []` is not the same as asking for everything, because a list with no entries matches no Workspace.